A cached plugin catalog at an airline went stale. Its refresh job re-reads only plugins whose modification time has moved, yet after an admin changed a whole collection's baseline access in Claude Enterprise, no timestamp moved.

That is how the Plugins API behaves. Changing a marketplace's `default_installation_preference` through `POST /v1/organizations/plugin_marketplaces/{marketplace_id}` leaves every plugin's `updated_at` alone. The change is recorded as a single `marketplace_updated` event, with no events for individual plugins, so the job should treat that event as its signal to refresh the marketplace's plugins.

Writing the value that is already set changes nothing, with one exception. A marketplace whose default was never set reports `not_available` while holding no actual setting. Its first write therefore counts as a change, even when the value written is `not_available`. The update needs an Enterprise Admin API key with `write:plugins`.